The `org:admin` scope is what lets a login or federation profile see service account and federation resources on the Claude API. Without it, the Anthropic Terraform provider (`anthropics/anthropic`, beta) stops with an error when a plan, apply or destroy reaches those resources. They remain in Terraform state. The error reflects what the credential can see, and it does not show that the resources have been deleted.